When the self-hosted Agent Proxy for Claude Code has its own AWS or Google Cloud identity, that identity's permissions are the limit to depend on for what sessions can call. The proxy also offers blocks on dangerous cloud calls, but they work on a best-effort basis and stay off until you enable them. Enable them before the identity's entry goes into the secrets file, choosing `all`, or a list of types when sessions require calls that `all` would block. That value goes in the environment variable `SELF_HOSTED_AGENT_PROXY_BLOCK_DANGEROUS_CLOUD_CALLS`.